**Q: Two bad weeks on my ads. Is that a trend?**

The ad-manager skill in Anthropic's Small Business plugin says to be wary of treating it as one. Reading two weeks of data as a trend is among the failure modes it warns Claude about, because small accounts swing hard from week to week. The skill claims that half of all "the ads stopped working" panics are normal variance, meaning ordinary ups and downs in results. It also says that reacting to those swings has a cost of its own: it destroys the ad platform's learning and makes results worse than they were.